Two product lines at a medical-billing-code lookup vendor are merging, and a manager proposes removing the older registration tonight and recreating it if anyone complains.

That plan has no way back. The registration is a Linked billing app under Claude Platform OAuth (beta), through which customers pay for Claude usage from their own organizations. Deleting it can't be undone and unlinks every customer. The client ID stops working, every OAuth token is revoked, and requests that bill a customer are refused. Anthropic doesn't email customers, so the vendor has to tell them first. Offering Linked billing again takes a new app, which starts in testing with a new client ID. Each customer has to link it, and the monthly spend caps that customers set on the old app don't carry over.